# Troubleshooting: a Spring AI Java MCP server that fails with its client

This entry covers the Java Model Context Protocol (MCP) weather server built with Spring AI's MCP boot starter, a STDIO-based server.

**One particular client cannot connect.** Compare protocol versions. This server uses MCP protocol version 2025-11-25, which is what the latest stable MCP Java SDK release supports. Connection works for clients that support 2025-11-25 as well, and it fails for clients limited to 2026-07-28.

**The server broke after debug output was added.** Search the code for `System.out.println()` and `System.out.print()`. Both send text to stdout, which corrupts the JSON-RPC messages of a STDIO-based server and breaks it. Delete every such call.

**No print calls remain, yet the problem persists.** Inspect the logging setup. The recommended practice is a logging library that writes to stderr or to files, with every configured library verified not to write to stdout. Also compare your settings with the ones this server is meant to have, a disabled banner and an empty console pattern. In `application.yml`:

```yaml
logging:
  pattern:
    console:
spring:
  main:
    banner-mode: off
```

The `application.properties` form is:

```properties
spring.main.bannerMode=off
logging.pattern.console=
```

**The same logging caused no trouble in another server.** That server may be HTTP-based. Logging to standard output is acceptable there because it does not interfere with HTTP responses. Code moved from an HTTP-based Java MCP server into a STDIO-based one needs its stdout writes removed first.